A developer is building a tester for a video-conferencing product that has both a web client and a desktop app. He already has a custom tool called `browser` that opens links. After he adds Anthropic's browser control beside it, the Claude API returns `invalid_request_error`.

The conflict is the name. `browser_toolset_20260801` is a client toolset, one entry declaring a fixed set of member tools, and no other tool named `browser` may appear alongside it. Likewise, a tool named `computer` cannot accompany `computer_toolset_20260801`. Listing the same toolset twice is rejected as well.

He renames his custom tool, for example to `open_link`. Covering web and desktop in one request is allowed, because the two different toolsets can share a `tools` array:

```json
[
  { "type": "computer_toolset_20260801" },
  { "type": "browser_toolset_20260801" }
]
```